Never display a compaction summary to end users, because it may contain confidential values even when the prompt says to omit them. If you write your own summarization prompt, include three directions: drop values that the system prompt or system messages forbid revealing, retain the rule guarding each one, and allow content the user shared. Claude Opus 5.6 and Claude Sonnet 5.6 get those directions from the default prompt, which is discarded once you pass `instructions` in the `compaction` parameter of on-demand compaction, the Claude API beta behind header `compact-2026-09-04`.